A recruiter asked for one thing: candidate records pulled with their phone numbers. His hiring app turns out to be on Zapier with a long list of actions, and he wonders which ones Claude will use. The build-connector skill in Anthropic's small-business plugin picks from the scope, meaning what the owner defined at the start, and not from the app page. It takes the one search or read action and the fewest write actions that deliver exactly that, and ignores the rest.

Each action's fields are checked before anything is promised. If the read action doesn't return phone numbers, that deviation is surfaced before building, not after. If the app lacks the specific action he needs, being on Zapier doesn't make it a match; Claude says why plainly and continues with `discovery.md`, section 3.